**Q: Can we postpone deciding who owns the encryption key and the bucket until the EFS setup is finished?**

You can't, because that decision shapes the setup itself. Before you prepare a Claude Platform organization to offer Enterprise Frontier Safeguards (EFS) to customers, you choose a path, meaning who holds the key and who holds the storage bucket. Two later steps depend on it: connecting your bucket and creating the workspace that has EFS turned on. If every one of your customers holds their own key and bucket, you skip both of those steps. The skip applies only when that is true of all your customers, not just most of them.